**The `region` of a `zoom`**

`region`, the area given to `zoom` in Claude's browser use tool (`browser_toolset_20260801`), is expressed in full-viewport pixels, the same space as every other coordinate in the toolset. That space matches a full-viewport `screenshot`: the origin sits at the top left of the rendered page, and no desktop or window frame surrounds it. Zooming does not establish a new frame, so coordinates that Claude sends after receiving the zoomed image are full-viewport pixels as well.